# Three ways a PRD checks its own work: a comparison

A product requirements document (PRD) written with the write-spec skill, part of Anthropic's product-management plugin, contains several kinds of check. They differ in what they examine.

**User stories.** Write-spec describes a good user story as Testable, meaning there is a clear way to verify that it works. Testability sits beside five other qualities: Independent (deliverable on its own), Negotiable (open to discussion, not a contract), Valuable (to the user and not only the team), Estimable (the team can roughly gauge the effort) and Small (finished in one sprint or iteration).

**Acceptance criteria.** These state the expected behavior of a requirement. The skill has Claude write them either as a checklist or in Given/When/Then format, where Given names a precondition or context, When names the user's action and Then names the expected outcome.

**Success metrics.** These measure the feature after launch and come in two groups.

| | Leading indicators | Lagging indicators |
|---|---|---|
| How fast they move | Quickly, in days to weeks | Slowly, over weeks to months |
| What they include | Adoption rate, activation rate, task completion rate, time to complete, error rate, feature usage frequency | Retention impact, revenue impact, NPS or satisfaction change, support ticket reduction, competitive win rate |

Two of the leading indicators are easy to confuse. Adoption rate is the percentage of eligible users who try the feature, while activation rate is the percentage of users who complete its core action. Among the lagging indicators, revenue impact asks whether the feature drives upgrades, expansion or new revenue, and competitive win rate asks whether it helps win more deals.